**Where does the uploaded PDF go in a Ruby `messages.create` call? I expected a top-level `files` parameter.**

It goes inside the user message, as a content block. With the Anthropic Ruby SDK, make `content` an array that holds a `document` block pointing at the Files API upload and a `text` block with your instruction. In this example, `file` is the object returned by `client.files.upload`:

```ruby
message = client.messages.create(
  model: :"claude-opus-5-6",
  max_tokens: 16000,
  messages: [{
    role: "user",
    content: [
      { type: "document", source: { type: "file", file_id: file.id } },
      { type: "text", text: "Summarize this document." }
    ]
  }]
)
```

The outer `type` is `"document"`, the source's `type` is `"file"`, and `file_id` carries the upload's ID. The Files API is out of beta, so `client.files` needs no beta header on SDK 1.64.0 or later.